**Where Claude's questions reach your code (Claude Agent SDK)**

To show a user the clarifying questions that Claude asks, an application first needs a place to receive them. In the Claude Agent SDK they come through the same callback that handles tool approvals, marked by the tool name `AskUserQuestion`. That callback goes in the query options, under the name `canUseTool` in TypeScript and `can_use_tool` in Python. This TypeScript placeholder registers it and approves every call, so it has to be replaced with real question handling:

```typescript
const options = {
  canUseTool: async (toolName, input) => {
    // toolName equals "AskUserQuestion" for a clarifying question
    return { behavior: "allow", updatedInput: input };
  }
};
```